**`messages.append(...)` steps are untouched by error handling (Python)**

The two `messages.append` calls in a manual Claude API tool loop record Claude's turn and then the tool outcomes. Adding error handling does not change them. As long as `response.stop_reason == "tool_use"`, the loop stores both entries and requests the next response. The `tool_results` list mixes failed and successful results.

```python
messages.append({"role": "assistant", "content": response.content})
messages.append({"role": "user", "content": tool_results})

response = client.messages.create(
    model="claude-opus-5-6",
    max_tokens=1024,
    tools=tools,
    messages=messages,
)
```